Scores for a poetry-feedback app do not climb steadily with effort, so its developer wants to run every effort level of a Claude model that has already met the quality target at low effort, in case a surprise is hiding there.

When the goal of the search is a lower Claude API bill, those runs cannot change the outcome. The passing cell, one tier at one effort level, becomes the incumbent, the configuration to beat on cost. Every higher-effort cell of that tier costs more than the pass. If one clears the quality floor it is still more expensive, and if it misses the floor it is out anyway. Dropping the rest of the row therefore needs no assumption about quality and holds even when quality is non-monotonic in effort. The eval budget goes to the next tier down instead.